Compensation + Benefits is the conditional sixth part of a job post in the Job Post Structure Guide, which belongs to the job-post-builder skill in Anthropic's Small Business plugin. When included, it lists the salary range, equity if applicable, and 3–5 standout benefits. If the user has not provided compensation, the guide tells Claude to omit this part entirely and not to invent a range.